`computer_toolset_20260801` is the replacement for the `computer_20251124` tool wherever the older type returns the 400 `does not support tool types: computer_20251124`. That happens on Claude Opus 5.6 and Claude Sonnet 5.6, on Claude Opus 5.5 on the Claude API, and on Claude Fable 5.2 and Claude Mythos 5.2 everywhere except Amazon Bedrock. The definition takes no `name` and no display size, and it needs no beta header:

```json
{"type": "computer_toolset_20260801"}
```

The agent loop must also be updated for member tool calls, meaning calls to the tools in the toolset.